**Q: I expected an environment's packages to be one flat list of names, so my code loops over `config.packages` as an array and breaks. What shape does the Claude API really return?**

It's an object, with a separate array for each package manager. In the example response of the Claude API's beta Get Environment endpoint (`GET /v1/environments/{environment_id}`), a cloud environment's `config.packages` looks like this:

```json
"packages": {
  "apt": [],
  "cargo": [],
  "gem": [],
  "go": [],
  "npm": [],
  "pip": [
    "pandas",
    "numpy"
  ],
  "type": "packages"
}
```

The six arrays are `apt`, `cargo`, `gem`, `go`, `npm` and `pip`. Only `pip` has entries in this example, and the other five are empty. If you iterate over the object's keys, skip `type`, because its value is the string `"packages"` and not an array.